A commercial counsel at a solar installer compares two drafted emails to outside law firms. One has pointed questions, while the other, for a case opened recently with few notes, is brief and general. She suspects something went wrong.

That difference is intended in the `/oc-status` skill, part of the litigation-legal plugin in Anthropic's claude-for-legal repository. The skill drafts status requests from each matter's files, and `matter.md` holds the matter's context: its current posture and open questions. The skill tells Claude not to generate content it doesn't have. In its words, "If `matter.md` is thin, the email is short and asks broad-status questions. The skill doesn't invent specific questions from nothing."

Items such as pending decisions and specific asks are drawn from the open questions in `matter.md`. If none require outside counsel's input, the pending-decisions item is omitted and the list is renumbered.